An assembler at a pump factory can't seat a dowel pin snugly and messages the quality desk: "hole too big." The engineer who reads it has no idea how far off the part is.

The `ncr-writeup` skill in Anthropic's Claude for Manufacturing plugin addresses exactly this wording. It teaches that a nonconformance report (NCR), the formal record that something missed its requirement, should state the observed condition as a measurement where possible. Its illustrative example is to write "Hole diameter 0.512 in," not "hole too big." What was found is the first of the four questions an NCR answers, and the next one, which requirement was violated, depends on it. When the engineer brings the finding to Claude, the skill has it take the measurement as recorded, together with the gage that produced it.